The `compaction` parameter (`{"type": "summarize"}`, Claude API beta `compact-2026-09-04`) can be sent after any completed turn, which leaves the timing of a summary to your code. A practical trigger adds `input_tokens` and `output_tokens` from the last response's `usage`, then checks the sum against a limit you choose below the model's context window. With prompt caching, add the two cache token counts too. In Python, where `response` is the latest reply:

```python
COMPACT_AT_TOKENS = 2000  # low for a demo; set near your real input budget
conversation_tokens = response.usage.input_tokens + response.usage.output_tokens
should_compact = conversation_tokens > COMPACT_AT_TOKENS
```